Wei, a data engineer, has Claude Code sessions upload large test files to a staging service. She wants to know whether those uploads detour through Anthropic or leave from her own network, since all session traffic passes a gateway that her team hosts.

With the self-hosted Agent Proxy, allowed requests are forwarded from her network to services and hosts, whether these are inside the network or outside it. Today, bodies pass directly between the proxy and the host, so her files go from the proxy to the staging service.

Two cases differ. GitHub traffic relayed in sessions that use Anthropic-managed git goes to Anthropic with its body. And when the host is Anthropic's, the request reaches Anthropic or the provider that serves the site, body included. For example, a third-party provider serves `code.claude.com/docs`.